**Where the prefix on an MCP tool name comes from**

Several MCP tools that all start with the same word and three underscores share an origin. In Claude Managed Agents on Amazon Bedrock, available in beta, that leading word identifies what was placed behind the AgentCore Gateway to supply them, for instance your own MCP server or an AWS Lambda function. In `tickets___search_tickets`, the prefix `tickets` is that name, and `search_tickets` is the tool. The thing behind the gateway is called a target.